**Q: With the resumption beta in the Anthropic TypeScript SDK, I figured `finalText()` would return partial text from a cut-off block, and that resuming would replay the deltas so I'd have to dedupe. Correct?**

Neither part holds. On beta streams with `resumption` enabled and the `resumption-2026-10-08` beta, `finalText()`, the `MessageStream` method that resolves with the last message's text, leaves out the text of a block that was cut off. If there is no other text, it rejects, so be ready to catch that.

The response that resumes the turn does repeat the cut-off block. However, the `text`, `thinking`, `inputJson` and `citation` events do not fire for the repeated output. Their snapshots, such as the `textSnapshot` passed to a `text` listener, do include the repeated output.